A small-business owner who codes on the side has started a test of some category-sorting prompts. While it runs, he wonders where the outcome will appear and how he is supposed to study it afterward.

He is running the classification evaluation from Anthropic's claude-cookbooks repository, which uses Promptfoo. When the evaluation is complete, the terminal prints the results for each row in the dataset. The next step is to go back to `guide.ipynb`, the main tutorial notebook, and analyze the results there.

The terminal is not the only place to see them. The output section of `promptfooconfig.yaml`, the file that orchestrates the evaluation, defines the path for an output file, and Promptfoo can output results in many formats. Alternatively, he can use Promptfoo's web UI to view them.